**Accepting, declining, or canceling an MCP form from a hook**

During MCP tool execution in Claude Code, a hook can supply form field values and choose among three outcomes: accept, decline, or cancel. The outcome goes in `action` and the values go in `content`, both nested in `hookSpecificOutput`. Declining has a second route, which is returning `decision: "block"` at the top level of the JSON. Two events work this way, `Elicitation` and `ElicitationResult`.